# How to enable Claude Code's Bash sandbox for all your projects and prove that it is active

Bash sandboxing in Claude Code limits where Claude's shell commands can write and which websites and servers they can connect to. The `/sandbox` command enables it for a single project. To cover your projects in one step, put this in your user settings file, `~/.claude/settings.json`, or ask Claude to make the edit:

```json
{
  "sandbox": {
    "enabled": true
  }
}
```

If you use auto mode, restart Claude Code after turning sandboxing on.

## Test it

1. Launch Claude Code in a project where sandboxing is on. Avoid your home folder, because the first test command writes there.
2. Switch to the Manual permission mode. In other permission modes, Claude's request to rerun a command outside the sandbox can be approved, and that rerun can succeed.
3. Ask Claude to run the two commands below, approving each if prompted.

```bash
touch ~/sandbox-probe
curl --noproxy '*' https://example.com
```

4. Should Claude ask to rerun either one unsandboxed, choose **No**.
5. Ask Claude what each error says, since the error text goes to Claude.

## Expected results

A working sandbox blocks both commands.

| Command | Platform | Error |
| - | - | - |
| `touch ~/sandbox-probe` | Linux and WSL2 | `Read-only file system` |
| `touch ~/sandbox-probe` | macOS | `Operation not permitted` |
| `curl --noproxy '*' https://example.com` | macOS, Linux, WSL2 | `Could not resolve host` |

When a file named `~/sandbox-probe` shows up instead, the write went through. Delete the file, then type `/sandbox` and confirm two things: sandboxing is on, and the programs it needs are installed.